Priya has just been promoted to director of engineering at a logistics firm, and she wants to hear how leaders at other companies are reorganizing their teams around AI coding tools. She would rather listen to practitioners than read forecasts.

"Office Hours with Boris Cherny" is an Anthropic interview series on this subject. Boris Cherny, the creator of Claude Code at Anthropic, talks with technical leaders about what is changing for their teams. The topics run from how they are building with Claude Code to organization design and the shifting workflows that come with it.

One installment suits Priya's new role closely. Titled "Building the case for leaders who ship with DoorDash," it featured Andy Fang, co-founder and CTO of DoorDash. It was published on claude.com as a Q&A with a full transcript of the conversation between Cherny and Fang.